# Decision guide: which authentication method suits a remote server in the MCP Registry?

Publishing a remote Model Context Protocol (MCP) server to the MCP Registry (currently in preview) requires proving control of the namespace at the start of the server `name`. The available proof depends on the authentication method, so the choice of method shapes the name that users see.

| Method | Example `name` | What it proves | What it leaves unproven |
|---|---|---|---|
| GitHub authentication | `io.github.my-username/weather` | Control of the `my-username` GitHub account | Control of the domain serving the remote URL |
| DNS authentication | `com.example/weather` | Control of `example.com` | That the remote URL is on `example.com` |
| HTTP authentication | `com.example/weather` | Control of `example.com` | That the remote URL is on `example.com` |

**If the server runs on a domain you control,** consider DNS or HTTP authentication. The server name then reflects that domain, and a user comparing the name with the remote URL can see that both belong to one publisher.

**If you publish with GitHub authentication,** expect the name to vouch for your GitHub account alone. It carries no proof about the domain behind the URL.

**If you are looking for a method that verifies the URL itself,** none of them does. The Registry checks the namespace and skips any check on who controls the remote URL, regardless of method.

**If the server has no package,** package checks play no part in the decision. A `server.json` containing only `remotes` can omit `packages`, and package ownership verification does not apply to that server.